The `model` key in the `agent.md` frontmatter of Field monitor, a Claude Managed Agents template that writes weekly briefs from software blogs, is an object rather than a single string. Its nested `id` selects `claude-opus-5-6`, and its nested `effort` is set to `low`.

```yaml
model:
  id: claude-opus-5-6
  effort: low
```